The scan is the check that the Claude plugin directory's developer portal runs after a plugin is submitted. It runs on each new commit that the directory picks up from the branch or tag that it follows. A scan does two things: it checks the plugin's files again, and it runs a security scan. The results appear on the plugin's page in the developer portal at claude.ai/directory/manage.